# Comparison: `glob`, `grep` and `read` versus `web_fetch` in `agent_toolset_20260401`

In the Anthropic Terraform provider (public beta), a Managed Agents agent is an `anthropic_beta_agent` resource. Per-tool overrides for its `agent_toolset_20260401` toolset go in the list `tools.agent_toolset_20260401.configs`. The entries in that list do not all accept the same attributes.

| Attribute | `glob`, `grep`, `read` | `web_fetch` |
|---|---|---|
| `enabled` | yes | yes |
| `permission_policy` | yes | yes |
| `allowed_domains` | no | yes |
| `blocked_domains` | no | yes |
| `max_content_tokens` | no | yes |
| `url_sources` | no | yes |

Every attribute in the table is optional. The `glob`, `grep` and `read` entries stop at two, `enabled` and `permission_policy`. The `web_fetch` entry has six: the same pair plus four that concern fetching.

Two of the additional four are the domain lists, which name hosts that may or may not be fetched and cannot be used together. The remaining two address other questions.

`max_content_tokens` is a Number that concerns volume. It caps the tokens of fetched text content placed in context on each call. Binary content such as PDFs is not subject to it.

`url_sources` concerns provenance, meaning which sources contribute the URLs that the tool may fetch. Its nested attributes cover custom tools' results (`client_tool_results`), results of the `web_search` and `web_fetch` tools (`server_tool_results`), and URLs in the text of user messages (`user_input`). If `url_sources` is omitted, every source is allowed.

None of these four attributes appears in the schema for `glob`, `grep` or `read`. For those three tools, availability and permission policy are the only per-tool settings.